**Statuses 400, 404 and 413 on Managed Agents endpoints**

HTTP 400, 404 and 413 each map to one error type on Claude Managed Agents (beta) endpoints, reported in the `error.type` field of the JSON body.

| Status | Error type | Meaning |
|---|---|---|
| 400 | `invalid_request_error` | The request is malformed or lacks required parameters |
| 404 | `not_found_error` | The requested resource does not exist |
| 413 | `request_too_large` | The body is over the maximum allowed size |

Of the three names, `request_too_large` is the one without an `_error` suffix.